A systems administrator named Olu has a file of confusing log lines from last night's backup job. His habit is to open the file, copy the text and paste it into a chat window. He would rather get one answer in his shell and move on.

The `-p` flag of the Claude Code CLI does this. `claude -p "query"` sends the query via the SDK and then exits, instead of starting an interactive session:

```bash
claude -p "explain this function"
```

The same form processes piped content, meaning the output of another shell command passed along with `|`. Olu can therefore feed the file straight in:

```bash
cat logs.txt | claude -p "explain"
```

Claude Code processes the contents of `logs.txt` with the query "explain" and exits, so no copying and pasting is needed.